**Q: We already run an `inferenceCredentialHelper` in Claude Desktop on 3P. Will a headers helper for an MCP server behave identically? I was hoping it could also swap the auth header on our OAuth server.**

It follows the same execution model with three differences. The headers helper, set with `headersHelper` on a `managedMcpServers` entry, has a 30-second time limit, doesn't receive `CLAUDE_HELPER_CONTEXT`, and can't prompt for input. A script that relies on that context or asks the user something needs reworking first.

Your OAuth plan won't work: on `oauth` entries, the helper never replaces the `Authorization` header. Its scope is also limited to servers provisioned through managed configuration.